# Troubleshooting: App Attest doesn't work with Claude for Foundation Models

**Applies to:** the beta Claude for Foundation Models Swift package on the OS 27 betas, configured like this:

```swift
ClaudeLanguageModel(
  name: .sonnet5,
  auth: .appAttest(clientID: "clid_...")
)
```

**What should happen.** On the app's first use of Claude on a device, it asks Anthropic for a challenge, attests the device with Apple's `DCAppAttestService`, and trades the verified attestation for an access token. The package performs these steps and fetches new tokens as old ones expire. Missing attestation code in your app is therefore not the cause, as there is none for you to write.

**Check 1: where is the app running?** App Attest requires a physical device. The Simulator can't perform it, and neither can hardware without a Secure Enclave. For Simulator work, switch to a development key:

```swift
ClaudeLanguageModel(name: .sonnet5, auth: .apiKey("YOUR_API_KEY"))
```

Return to `.appAttest` when running on a device.

**Check 2: where do requests go?** This mode is available only for apps that send requests to the Claude API at `api.anthropic.com`. If traffic is meant to pass through your own back end, the matching `auth:` mode is `.proxied`. Of the three modes, `.appAttest` is for shipping without a back end, `.proxied` is for routing through one, and `.apiKey` is for development.

**Check 3: which workspace owns the integration?** The client ID comes from an app integration in the Claude Console. That integration belongs to a single workspace, which pays for the app's usage. App Attest fails to work if the workspace has Anthropic Human Review turned off. An existing integration can't be moved to a different workspace later.